**Limit and compliance tasks of the Admin role on Claude Platform on AWS**

The Admin role in the Claude Console for Claude Platform on AWS can request higher rate limits and can set monthly spend limits for the organization and its workspaces. Admin is also required for the **Compliance** page, where the Compliance API is turned on. The **HIPAA compliance** card needs it too; that card is on the **Data retention** page, for organizations with an active private offer.